**Worked example: two sites and a third-party deployment of Claude Desktop**

Consider an admin responsible for a third-party deployment of Claude Desktop, whose built-in browser lets users allow individual sites to reach their local network. The admin wants to know how much `builtinBrowserBlockedDomains`, a setting available to admins on third-party deployments, can control. Two cases give the answer.

*Case one: a site tries to reach a device.* A user opens an HTTPS site in the built-in browser, and the site attempts to reach a device on the user's network. Under the browser's per-site permission, a first attempt like this one brings up a question, and the user decides whether to allow it. The admin also has a control here, because `builtinBrowserBlockedDomains` can block devices.

*Case two: a site tries to reach a local app.* A second HTTPS site attempts, for the first time, to reach an app on the user's own computer. Again the built-in browser asks, and the user chooses whether to permit it. This time the admin's setting does not apply, since `builtinBrowserBlockedDomains` cannot block local apps.

Putting the cases side by side, the first-time prompt in Claude Desktop's browser covers both kinds of target, apps on the computer and devices on the network. The `builtinBrowserBlockedDomains` setting covers only one of them, the devices.